An IT administrator at a small school wants an agent to work through a list of features from a shell script, with a review after each build and nobody typing prompts.

The repository anthropics/cwc-long-running-agents gives an example headless wrapper:

```bash
while grep -q '"passes": false' test-results.json; do
  claude -p "Read PROGRESS.md and build the next unfinished feature per CLAUDE.md."
  VERDICT=$(claude --agent evaluator -p "Review the most recent commit against its spec.")
  [ "$(echo "$VERDICT" | head -1)" = "PASS" ] || echo "$VERDICT" > NEXT_FINDINGS.md
done
```

The loop continues while `test-results.json`, the file that lists each feature's status, still contains a failing entry. The first command starts a builder session. The second runs the evaluator subagent and captures its verdict. Unless the first line of the verdict is `PASS`, the whole verdict is written to `NEXT_FINDINGS.md`. Each pass is a fresh context. The repository describes its contents as example ingredients, not a turnkey harness.